Choosing the scope of a 1–3 item math check means picking among the fine-grained learning targets that make up a standard. The k12-check-for-understanding skill (anthropics/k12-teacher-skills) warns that the first target in the list is not the most assessable, so Claude is told to look at every one. The list of candidate anchors comes from the Learning Commons Knowledge Graph, using the standard's stored identifier:

```
find_learning_components_from_standard(caseIdentifierUUID)
```